# Worked example: reviewing a new end-to-end test

Suppose a contributor to the Claude Agent SDK for Python (anthropics/claude-agent-sdk-python) proposes a new test for the `e2e-tests/` directory. The draft has no marker, takes no fixtures, sends a long prompt and checks a mocked response. A reviewer can compare it with the five guidelines in the e2e-tests README.

1. **Marker.** The test should carry the `@pytest.mark.e2e` decorator.
2. **Key.** It should use the `api_key` fixture, which ensures that an API key is available.
3. **Prompt.** The long prompt should be simplified to minimize costs. End-to-end tests make actual API calls to Claude, billed according to the user's Anthropic pricing plan. By the README's account, existing tests use simple prompts to hold down token usage, each typically needs 1-3 calls, and the full suite should come in under $0.10.
4. **Evidence.** The test should verify actual tool execution, not just mocked responses.
5. **Documentation.** Any special setup it needs should be written into the e2e-tests README.

After the first two fixes, the outline looks like this, with a placeholder name:

```python
@pytest.mark.e2e
def test_example(api_key):
    ...
```

For the fourth point, the reviewer can cite the MCP (Model Context Protocol) calculator tests in `test_mcp_calculator.py` as a model. Every one of them confirms that the response contains a `ToolUseBlock`, which shows that a tool was really called. Each also confirms that the tool received correct inputs, that the expected result was returned, and that the permission system was enforced.